**`CLAUDE_CODE_MAX_RETRIES`**

`CLAUDE_CODE_MAX_RETRIES` sets the retry limit that Claude Code applies when it retries failed API requests internally. The default value is 10, and the setting is capped at 15. Both figures change when `CLAUDE_CODE_RETRY_WATCHDOG` is set: the default then becomes higher and the cap no longer applies. This example sets the limit to the ordinary maximum:

```bash
export CLAUDE_CODE_MAX_RETRIES=15
```